**Q: What happens if I ask Claude to collect data in Tres Finance before I've added any wallets or connected things properly?**

The tres-data-collection-commit skill in the TRES Finance plugin for Claude Code tells Claude to stop in both cases. With no wallets onboarded, the `internalAccount` query returns `totalCount: 0`, and a commit (the on-chain data collection run) has nothing to collect. The skill has Claude tell you to add wallets first, point you to the `tres-wallets-upload` skill, and stop there.

A connection problem shows up through `get_viewer`, the TRES MCP tool that verifies you are authenticated. If that call fails, the skill tells Claude to say the TRES MCP is not connected and stop.